The **MCP server** button, found under **MCP servers** while configuring an agent in the Claude Console, is how a server behind an MCP tunnel gets attached. MCP tunnels on Claude Platform are in research preview and connect Claude to private MCP servers. After clicking the button, select the tunnel and complete two fields:

- **Subdomain**: `echo` in the quickstart
- **Path**: `mcp` in the quickstart

With those values the agent points at the quickstart's sample server, whose address is `https://echo.<your-tunnel-domain>/mcp`.